**I'm on Windows and audio playback fails in the ElevenLabs voice assistant from claude-cookbooks. I assume I have to track down and install PortAudio by hand?**

Usually you don't. According to the ElevenLabs <> Claude cookbook, PortAudio typically installs automatically with the `sounddevice` package on Windows, which is the package its script uses for microphone recording. The piece that needs manual work is FFmpeg. Install it from ffmpeg.org (https://ffmpeg.org/download.html) and add it to your system PATH. Once FFmpeg is installed and on the PATH, reinstall the Python dependencies with `pip install -r requirements.txt`.